The cancellation deadline for a Claude Pro, Max, or Ultra subscription is 24 hours before the next billing date. A subscriber who cancels at least that far ahead avoids being charged for the next billing period. The same 24-hour margin applies to plans bought on claude.ai or Claude Desktop, through Claude for iOS, and through Claude for Android.